Claude Opus 5.5 and Claude Opus 5.6 differ for an organization that wants to keep zero data retention on the Claude API. Claude Opus 5.5 doesn't require data retention, so calling it is an alternative to enabling 30-day retention on a workspace. With Claude Opus 5.6, the step to take is checking whether the organization can become eligible under Legacy ZDR, the legacy zero data retention arrangement.